A company sells an invoice-reconciliation agent and deploys it on whichever cloud each customer already uses. The lead developer wants Claude to ration its tokens over long reconciliation runs and needs to know where that works.

Task budgets, which give Claude an advisory token allowance for a full agentic loop, are in beta through the Messages API on these platforms:

- the Claude API
- Claude Platform on AWS
- Claude Models on Google Cloud (Anthropic managed)
- Claude Models on Google Cloud (Google managed)
- Microsoft Foundry (hosted on Anthropic)
- Microsoft Foundry (hosted on Azure)

Supported models differ by platform, so she checks the model and platform as a pair. Claude Opus 5.6, for example, is listed for task budgets on the Claude API but not on Microsoft Foundry (hosted on Azure). Requests set `output_config.task_budget` and include the beta header `task-budgets-2026-03-13`.